When a spec changes, the prototype built from it can follow without anyone asking. Claude Cowork can check the project folder every weekday morning, run the team's customized `/design-handoff` skill again and rebuild the clickable HTML with a bumped version stamp:

```
/schedule Weekdays at 7am, check Prototypes/Invite-Flow for changes and re-run /design-handoff, rebuilding prototype/index.html and bumping the version stamp.
```

This recurring job is a scheduled task. Besides the `/schedule` command in the prompt, it can be set up from Scheduled in the Cowork sidebar.